A Messages API request whose `messages` end with an assistant turn for the model to continue gets a 400 error from Claude Haiku 5.5, whether thinking is on or off. The same pattern is accepted by Claude Haiku 4.5 when thinking is off, so migrated code may still contain it. Closing `messages` with a user turn resolves the error. The rejected technique is known as assistant prefill.